**Q: When someone submits a multi-line field in a Claude Code mod, do I get an array of lines or one call per line?**

Neither. For an `Input` with `rows` set to 2 or more, both the `onSubmit` and `onInput` callbacks receive the whole text as one string, with its lines joined by `\n`. If the user enters `First` on one line and `Second` on the next, your callback gets `'First\nSecond'`. When your code needs separate lines, split the string yourself with ordinary JavaScript, such as `text.split('\n')`.

The field holds several lines only in the terminal and the Desktop app, on Claude Code v2.1.301 or later. In the VS Code extension and on earlier versions it holds one line.